A business school lecturer is preparing a class on private companies in a young sector. She wants to research several organizations, compare their performance and see which trends are emerging, and she would like to do it inside the AI tool she already works in rather than switching between websites.

Crunchbase MCP addresses this kind of work. It is Crunchbase's listing in the Claude marketplace, at claude.com/marketplace/plugins/crunchbase-mcp, where an "Add to Claude" button starts the setup. Crunchbase says it brings private market data and predictive signals into the AI tools and agents a person already uses. According to the listing, it gives access to company data, market signals and forward-looking predictions, which can be used to research organizations, compare performance and uncover emerging trends. Those three uses match the lecturer's three tasks, and Crunchbase describes the result as market intelligence "right inside your conversation."